# Questions about enabling HIPAA for the first time on Claude Enterprise

**Is the unified HIPAA configuration a separate step?**
No. When the Primary Owner enables HIPAA in an organization that has never had it, the unified HIPAA configuration is applied together with it.

**Can we reverse it?**
Not from organization settings. Download and review the Business Associate Agreement (BAA) and the Implementation Guide beforehand.

**What turns off?**
Every change that applies to an organization moving from the chat-only HIPAA configuration applies here too. In addition, all connectors, built-in integrations, and desktop extensions turn off, some default connectors are removed, and network egress goes off.

**Do our cloud features survive?**
Cloud sessions, Remote Control, and cloud scheduled tasks turn off even if they were on. Unified Claude, which combines chat and Cowork, is the exception. It can stay on, with code execution, if members could already use it.

**What do members lose?**
Computer use, feedback, ratings and surveys, sharing chats outside the organization, and some other features become unavailable.

**How do connectors come back?**
For each connector managed in organization settings, an Owner has to accept its terms before members can use it. The BAA still doesn't cover the connector, so keep protected health information (PHI) out of it.

**Are Skills covered?**
Partly. When an Owner has Skills on, storage of skill files is covered, but actions driven by skills are not. Skill names must not contain PHI.

**What about inspection and records?**
Inference hooks gain coverage after an Owner sets them up, though the endpoint that receives the requests falls outside the BAA. The Compliance API is covered for three record types: chat, local session, and cloud session.